If the reasoning in your most recent turns has to remain usable after older history is condensed, don't produce the condensed text yourself. On a Claude model with preserved thinking, Claude Fable 5.1 for example, thinking in turns that follow a client-written summary fails validation. A summary generated by the Claude API can be swapped in without that failure, as long as the other conditions hold, such as unchanged `system` and `tools` and unedited kept turns. The feature that generates it is compaction, in beta under `compact-2026-09-04`.